Podcast hosts prepare for interviews by reading what their guests have written, and a developer wants a Python script that takes an article link and returns an analysis. Claude's web fetch tool does the retrieval on the API side, so the script runs no downloader of its own.

With the Anthropic Python SDK, the tool goes in the `tools` argument of `client.messages.create`:

```python
import anthropic

client = anthropic.Anthropic()

response = client.messages.create(
    model="claude-opus-5-6",
    max_tokens=4096,
    messages=[{"role": "user", "content": "Please analyze the content at https://example.com/article"}],
    tools=[{"type": "web_fetch_20250910", "name": "web_fetch", "max_uses": 5}],
)
print(response)
```

Here `web_fetch_20250910` is the basic version, and `max_uses` caps the turn at five fetches. For long pieces, switching to `tools=[{"type": "web_fetch_20260318", "name": "web_fetch"}]` brings dynamic filtering, where Claude filters content with code before loading it. That requires Claude 4.6 or later or Claude Mythos Preview, and isn't offered on Azure-hosted Microsoft Foundry deployments.